Tomasz, an account executive covering forty manufacturing companies, keeps learning too late that one of them closed a funding round or started hiring heavily. He would like the news to reach his team's chat each morning.

The account-signals skill in the Deepline plugin, listed in the Claude marketplace, is meant for this. It tracks account signals, which are developments at the companies someone cares about, across a watchlist of companies. Deepline's listing says to use it for hiring trends, funding rounds, company news, industry trends and a daily Slack digest. Tomasz's forty accounts would form the watchlist, and the daily Slack digest is the listed option that matches his wish for a regular update in his team's Slack.